Credentials that Claude Desktop on third-party (3P) obtains from a credential helper are kept in memory for a limited time only. After that interval passes, the app throws the value away and re-fetches it. An administrator who needs to control the length of the interval, measured in seconds, uses the key `inferenceCredentialHelperTtlSec`.